A matching name is no proof that a plugin is yours. When the Plugins API for Claude Enterprise organizations rejects a new plugin because the marketplace has that name already, call `GET /v1/organizations/plugins/{plugin_id}` with the ID from `details.plugin_id` and see who appears in `created_by` (`null` if no creator is recorded). Add versions there only when it is your intended target. A different plugin, or a missing `plugin_id`, means choosing a new name. This procedure applies to the 409 code `plugin_name_taken`.